**Lab: wire a currency-rate service into the C# tool runner**

*Objective.* Give Claude Opus 5.6 a tool backed by an HTTP service, using the tool runner (beta) in Anthropic's C# SDK. The runner executes tools when Claude calls them and manages the conversation.

*Step 1: describe the tool.* A tool is a `BetaRunnableTool`. Its `Definition` is a `BetaTool` with `Name`, `Description` and an `InputSchema`, where `Properties` is a `Dictionary<string, JsonElement>` and `Required` lists mandatory fields.

*Step 2: write the body.* `Run` is an async delegate receiving `toolUse` and `cancellationToken`. Read arguments from `toolUse.Input`, and forward the token to the outbound call. `FetchRate` stands for your own method that returns a string.

```csharp
var client = new AnthropicClient();

var rateTool = new BetaRunnableTool
{
    Name = "get_rate",
    Definition = new BetaTool
    {
        Name = "get_rate",
        Description = "Get the exchange rate for a currency code.",
        InputSchema = new InputSchema
        {
            Properties = new Dictionary<string, JsonElement>
            {
                ["currency"] = JsonSerializer.SerializeToElement(new { type = "string" }),
            },
            Required = ["currency"],
        },
    },
    Run = async (toolUse, cancellationToken) =>
    {
        try
        {
            return await FetchRate(toolUse.Input["currency"].GetString()!, cancellationToken);
        }
        catch (HttpRequestException ex)
        {
            throw new BetaToolError($"Rate service unavailable: {ex.Message}");
        }
    },
};

var runner = client.Beta.Messages.ToolRunner(
    new MessageCreateParams
    {
        Model = Model.ClaudeOpus5_6,
        MaxTokens = 1024,
        Messages = [new BetaUserMessageParam { Content = "What is the rate for EUR?" }],
    },
    [rateTool]
);

Console.WriteLine(await runner.RunUntilDoneAsync());
```

*Step 3: run it.* `RunUntilDoneAsync()` drives the loop to its end.

*Step 4: simulate an outage.* Stop the service and run again. The runner turns the `BetaToolError` into a `tool_result` with `is_error: true` and the text you supplied. Add logging in the `catch` block to record the failure.

*Limit to note.* The C# runner constructs the `tool_result` block internally with no hook to alter it, so adding `cache_control` or otherwise modifying a result before it is appended is not currently supported.